# Handover memo: what our Claude Tag audit script covers and what stays manual

You are inheriting the script that audits Claude's Slack configuration. It runs on the Claude Tag API, which is in beta (header `experimental-claude-tag-2026-10-21`) and which we can use because we are a Claude Enterprise organization. It is written with the Python SDK, so its calls begin with `client.beta.organization.claude_tag`.

**Automated: Bundle attachments.** A Bundle is a named set of access such as connectors and repositories. For each Bundle's `capp_` ID, the script prints the targets, meaning the channels and workspaces it is attached to. The loop pulls additional pages by itself.

```python
import anthropic

client = anthropic.Anthropic()

targets = client.beta.organization.claude_tag.bundles.targets.list(
    "capp_011CZkZjLP1cWxj5EtMmdgbq"
)

for target in targets:
    print(f"{target.id}: {target.type}")
```

**Automated: channel lists.** The script lists channels workspace by workspace. We connected a Slack Enterprise Grid, so it makes a further pass over the channels stored under the Grid's ID. Keep that pass, since a full audit of a Grid organization requires it.

**Manual: claude.ai.** Targets don't reveal all of Claude's access, and the lists omit some channels. After each run, open claude.ai and look for what was left out. Bundles attached to our Slack defaults or to a rule covering many channels don't appear as targets, and Grid workspaces that aren't set up aren't listed.

**Manual: judgment.** The audit closes by comparing settings and access with our policy and flagging what it forbids. Two typical findings are an unapproved channel where Claude is on and a guest policy set to `allow`.